`bedrock-mantle` is an Amazon Bedrock endpoint with its own list of supported models. If you call it and that list doesn't include Claude Sonnet 5.6, call `bedrock-runtime` instead, the endpoint for the `InvokeModel` and `Converse` APIs and for the ID `global.anthropic.claude-sonnet-5-6`. Check support for the features you use, such as token counting, before you change endpoints.